So that a lawyer can decide which unanswered topics to settle before setup finishes, writing of the practice profile pauses until the user replies to a summary. The summary covers what was captured, lists skipped parts, placeholders left blank and questions deferred with "come back later", and singles out the most important gap and why it matters. Anything left open can be completed afterwards with `/litigation-legal:cold-start-interview --redo` or by editing the plugin config by hand. This pause is the gap-surfacing step of `cold-start-interview` in the litigation-legal plugin of anthropics/claude-for-legal.